# Briefing: What Anthropic's Python SDK 1.0 Removes

Version 1.0 of Anthropic's Python SDK is a breaking release, meaning that code written for an earlier version may need edits before it works with the new one. Anthropic advises developers to check before they upgrade, and its migration guide provides before-and-after snippets for every change.

**Minimum interpreter.** Python SDK 1.0 requires Python 3.10 or later. A project that still runs on an older interpreter has to move to a supported Python version as part of adopting the release.

**Removed surface.** The release drops three pieces of the SDK that had long been deprecated:

1. The legacy Text Completions API is no longer part of the SDK.
2. Messages methods no longer have the `temperature`, `top_p` and `top_k` parameters.
3. The tool runner no longer has its client-side `compaction_control`.

These three items were deprecated well before version 1.0, and this release is the point at which they were taken out. A team preparing for the upgrade can search its codebase for calls to the Text Completions API, for the names `temperature`, `top_p` and `top_k` in Messages calls, and for `compaction_control` wherever the tool runner is set up. Each match marks a place to compare against the corresponding before-and-after snippet in Anthropic's migration guide.